**My shell understands `~`, so the Python SDK's `EnvironmentWorker` for Claude Managed Agents will too, right?**

It won't. The SDK doesn't expand `~` in a self-hosted worker's working directory path, so `workdir` needs the full path. This matters mostly on macOS, where the read-only root volume prevents creating `/workspace` and you use `~/workspace` instead.

Run `echo ~/workspace` in your terminal and use its output wherever you would have written `/workspace`:

```python
worker = EnvironmentWorker(
    client,
    environment_id=environment_id,
    environment_key=environment_key,
    workdir="<full path printed by echo ~/workspace>",
)
```

The directory must already exist when the worker starts. Self-hosted workers for Managed Agents are in beta.